**Create in AWS and Create in Google Cloud**

**Create in AWS** and **Create in Google Cloud** are steps in the Claude Console's **Connect storage** dialog box. The first applies to Amazon S3 and the second to Google Cloud Storage. When the bucket belongs to your customer under Enterprise Frontier Safeguards (EFS), you hand over what the step shows, because the customer is the one who creates the bucket and runs the setup. You continue in the Console after they confirm that they ran it.